`usage` is a property on the response from `client.messages.create()` in the Anthropic TypeScript SDK. It reports the exact token usage of that one request, with counts such as `input_tokens` and `output_tokens`.

```typescript
const client = new Anthropic();

const message = await client.messages.create({
  max_tokens: 1024,
  messages: [{ role: "user", content: "Hello, Claude" }],
  model: "claude-opus-5-6"
});
console.log(message.usage);
// { input_tokens: 25, output_tokens: 13 }
```

The numbers in the comment are sample values that illustrate the object's shape.